**Newest-first or oldest-first session lists on Amazon Bedrock**

The most recently created Managed Agents session leads the list by default when sessions are listed on Amazon Bedrock through the beta endpoint `GET /anthropic/v1/sessions`. Sorting follows the `created_at` timestamp, and the direction can be reversed so that the oldest sessions appear first. Ascending order is requested with the value `asc` and descending order, the default, with `desc`; either goes in the `order` query parameter.

```http
GET /anthropic/v1/sessions?order=desc
```